Sven's Model Context Protocol (MCP) proposal has won its vote, and he tells his manager that the feature will be in the next specification. That promise is premature. Under MCP's SEP-3398, accepted on 2026-10-14, the cutoff is soft freeze, which falls 2.5 months before release. By then each SEP (a formal MCP proposal) included in the specification release must be Final and its changes merged. Being accepted does not satisfy the cutoff by itself.

Sven's checklist covers the specification text, applicable schema changes, a changelog entry, a completed reference implementation, and any conformance tests that SEP-2484 requires. All applicable requirements, tests included, must be met before merging. If one item slips, the proposal remains Accepted and is tracked for a later release, and the release date stays where it is.